A note inside a GoHighLevel conversation that only the team can see is called an internal comment, and it can carry a mention of a colleague when that is wanted. When someone asks Claude to "tell the team" or to add such a comment, the Conversations & SMS for GoHighLevel plugin from MakeBox has a skill for posting it, named `comment-for-team`.